**An empty `clientCapabilities` object**

An empty `io.modelcontextprotocol/clientCapabilities` object has a definite meaning in SEP-2575, the Model Context Protocol (MCP) proposal created 2025-06-18: the client supports no optional capabilities for that request.

```json
{ "io.modelcontextprotocol/clientCapabilities": {} }
```

It is not shorthand for "same as last time". Servers MUST NOT infer a client's capabilities from earlier requests, so each declaration in a request's `_meta` stands alone. SEP-2575 is kept as a historical record; the current MCP specification is the authority.